Travelers use a trip-planning site where they type whatever they like into a box and Claude writes back freely. The site's developer nearly abandons the idea of applying for Anthropic's safeguards program on Claude Platform, having heard that it is only for internal use.

The company may still apply. Enterprise Frontier Safeguards (EFS), in beta, accepts applications from companies whose Claude-based products are used by people outside the company. The developer's job is to classify the product. A product counts as a promptable offering when those outside people prompt the model and get open-ended responses, which describes the trip planner. The label matters because the application covers the company's internal use and products that are not promptable offerings, but it does not cover a promptable offering.